Suppose that, far into a lengthy session, Claude Fable 5 announces an action but makes no tool call, or requests approval that it does not need. A short answer of "continue" gets the work moving, as does "go ahead and do it end to end". This occasional pattern is known as early stopping. To define the pauses that are legitimate, add a checkpoint instruction:

```text
Pause for the user only when the work genuinely requires them: a destructive or irreversible action, a real scope change, or input that only they can provide. If you hit one of these, ask and end the turn, rather than ending on a promise.
```